A retail company's operations lead is about to roll out AI agents to handle multi-step back-office tasks. She asks whether faster attacks change anything for her project beyond what they change for the rest of IT. Anthropic's guide "Zero Trust for AI agents" says the AI-driven speed-up in exploitation matters twice for any organization deploying agents. First, the infrastructure the agents run on is exposed to AI-accelerated offense like the rest of the organization's estate, meaning its other systems. Second, the agents themselves introduce autonomy: they interpret goals, select tools, and execute multi-step operations. Her project therefore carries the same exposure as the rest of the company's systems, and it also adds the agents' own autonomy, which the guide counts as a separate reason for concern.